A logistics company's IT administrator, Tomás, keeps a wiki page that lists the two plugin catalogs his team has tested with Claude Code. New hires rarely read it, and they add plugins from whatever catalog they find in a blog post. He wants the list to be something the tool applies on its own.

The Claude Code setting for this is `strictKnownMarketplaces`. It is an allowlist of the plugin marketplace sources that users can add and install from, so it covers both steps: adding a marketplace and installing from it.

Tomás has to put the key in managed settings, the ones his organization deploys, because Managed is its only scope. Committing it to a repository's `.claude/settings.json`, or asking each developer to paste it into `~/.claude/settings.json`, isn't a supported way to set it.